**Q: I only want the summary text in my Python variable, with no intro sentence and no wrapper tags. What's the pattern?**

Combine a prompt instruction, a stop sequence and a string split, as the Claude Cookbook's summarization guide does. Put this in the prompt: "Do not preamble. Wrap your entire summary in <summary></summary> tags." Then call the API and clean the reply:

```python
response = client.messages.create(
    model=model,  # defaults to "claude-sonnet-5-5"
    max_tokens=max_tokens,
    system="You are a legal analyst specializing in real estate law, known for highly accurate and detailed summaries of sublease agreements.",
    messages=[{"role": "user", "content": prompt}],
    stop_sequences=["</summary>"],
)
return get_text(response).split("<summary>", 1)[-1].strip()
```

The stop sequence `</summary>` trims off the closing tag. `get_text(response)` supplies the reply text, and splitting on `<summary>` discards the opening tag along with anything before it. The final `.strip()` removes surrounding whitespace.